A drone-inspection firm writes its report generator in Go and would like to drop the sidecar that saves SPIRE identity tokens to a shared file. The worry is staleness: a token fetched once at startup expires quickly, since SPIRE's default lifetime is 5 minutes.

A token provider solves this. With Workload Identity Federation, the application gives the Anthropic SDK a function that fetches a JWT-SVID (SPIRE's signed identity token) from the SPIRE Agent socket over the SPIFFE Workload API. The SDK calls it before each token exchange, so the workload always presents an unexpired SVID to Anthropic.

The function relies on a Workload API client library. Go has go-spiffe and Python has py-spiffe, both mature. In the Go SDK, the function is passed through `option.WithFederationTokenProvider`. Token providers work in every Anthropic SDK language except Java, which must read the file written by spiffe-helper.